**Which overtime rule gets used**

A bakery owner named Devin had two bakers work long weeks before a festival. He is unsure how their extra hours will be counted, and he does not want either of them shorted.

Anthropic's small-business plugin addresses this in its payroll-prep skill. The skill notes that overtime rules vary by state and by how a business classifies its people, and that getting them wrong underpays someone. Its instruction to Claude has two branches. If the owner has stated an overtime rule, Claude uses that rule. If the owner has stated none, Claude uses the plain weekly-overtime default and says which rule it applied.

If Devin has given his rule, the bakers' hours are totaled under it. If he hasn't, he is told that the weekly default was used, so the basis for the overtime figures is visible to him.